The 400 error that Claude Opus 5.6 returns for a rejected MCP server name includes the naming rules. That makes it a practical check for the MCP connector: send one test request with the name in question, and read the rules from the error if the request fails. The check is needed only for names outside the known-safe group, which consists of short names of ASCII letters, digits, hyphens, and underscores, such as `example-mcp`.